Tomás, a platform engineer, installs his company's command-line tool from a private registry when a Claude Code cloud session starts. His setup script, the Bash script that runs before Claude Code launches, assumes the helper that supplies the registry token is always present.

That assumption isn't safe, because some Claude Code cloud sessions start without the `with-network-secrets` command. The script should test for it first:

```bash
#!/bin/bash
if command -v with-network-secrets; then
  with-network-secrets npm install -g @example/cli --registry https://npm.example.com
fi
```

The install uses the network secret saved for `npm.example.com`. In a session where the check fails and the install is skipped, Tomás asks Claude to try the same install command in the session, leaving off `with-network-secrets`.

He should also remember that the prefixed command, and programs it starts such as install scripts, can use any of the environment's network secrets and the session's GitHub access.